Before any post is staged, the social-content-engine skill in Anthropic's Small Business plugin has Claude check that every scheduled time is in the future. Claude is to compare each time against the current time and raise any that have passed with the owner, offering a choice between skipping and moving the post. The skill's sample wording is: "The Jul 8 post date has already passed. Skip it or move it?" Its reasoning is that content calendars built weeks ago go stale quietly.